**Which file did the first dogfood of Anthropic's code migration kit use for its stress test?**

It used encoder.py, a 304-line file from toml 0.10.2, the Python library that the first dogfood run of `code-migration-kit-with-claude-code` migrated to TypeScript. The artifacts of that run are preserved in the repository under `examples/run1-toml`, and the file `selection.md` records the choice under the heading "Stress-test file selection (criteria, not taste)". The note lists four points in its score rationale for encoder.py: coverage of the newest rule, coverage of inventory rows, two dead branches and a dispatch table. The directory holds run artifacts rather than runnable demos.